**`request_source` on spend limit activities**

`request_source` tells where a change to an org-level spend limit was made. Three activities in Anthropic's Compliance API feed (`GET /v1/compliance/activities`) carry it: `platform_spend_limit_created`, `platform_spend_limit_updated` and `platform_spend_limit_deleted`. Its values are:

- `"console"`: the change was made in the Claude Console.
- `"admin_api"`: the change was made through the Admin API.
- `"unspecified"`

The field is optional and can be null, so code that reads it should handle a missing value.